Kwame's ingestion pipeline chooses a parser by looking at each file's extension. For documents from Claude projects, he has started writing a long switch statement on the filename to work out what kind of content he will receive.

That branching is unnecessary for this source of documents. The Claude API compliance endpoint Get project document metadata, `GET /v1/compliance/apps/projects/documents/{document_id}/metadata`, returns `mime_type`, the MIME type of the document content. Its value is always `text/plain`:

```json
"mime_type": "text/plain"
```

Because the content is always plain text, Kwame can send every project document to his text handler. The `filename` field is still available as a label for the record. The text itself is fetched separately from `GET /v1/compliance/apps/projects/documents/{document_id}`, since the metadata response has no content body.